# Troubleshooting: Task-Tracking Tools Are Missing or Unexpected in the Python Agent SDK

**Symptom 1: the agent has no `TodoWrite`, `TaskCreate`, `TaskGet`, `TaskUpdate`, or `TaskList`.**

Check the model first. These five task-tracking tools are on by default only for Claude Opus 4.7, Claude Sonnet 4.6, Claude Haiku 4.5, and earlier models. Any other model has to be opted in, and that includes a model ID that Claude Code doesn't recognize. This default set holds in Claude Code v2.1.268 and later, the version the TypeScript Agent SDK bundles from v0.3.268.

**Symptom 2: code waits for `TodoWrite`, but only `Task...` calls arrive, or the reverse.**

Where task tracking is available, Claude Code provides one family or the other. You get the four Task tools unless `CLAUDE_CODE_ENABLE_TASKS=0` is set, in which case `TodoWrite` takes their place. Look for that variable in the environment.

**Symptom 3: a parser written for one family fails on the other.**

The shapes differ. `TodoWrite` receives a `todos` list and returns `oldTodos` (before the update) and `newTodos` (after it). Every item in those lists has the same three fields:

```python
{"content": str, "status": "pending" | "in_progress" | "completed", "activeForm": str}
```

`content` is the task description, and `activeForm` is its active form.

`TaskList`, in contrast, is called with an empty input, `{}`, and returns a `tasks` list whose entries look like this:

```python
{
    "id": str,
    "subject": str,
    "status": Literal["pending", "in_progress", "completed"],
    "owner": str | None,
    "blockedBy": list[str],
}
```

A parser that reads `content` will find no such key in a `TaskList` entry, where the short title is `subject`. A parser that reads `id` will find none in a todo item.